`requires_action` marks a thread that is blocked on a pending tool call. When a `user.interrupt` hits a child thread in that state in Claude Managed Agents (beta), every pending call is closed with an error tool result reading `"Tool execution was interrupted before completion. Please retry."` The thread then emits `session.thread_status_idle` again, this time with `stop_reason: end_turn`. That transition is direct, and the model is not sampled. Threads belonging to a workflow run are outside this behavior and come under the dynamic-workflow interrupt rules.